The team behind a homework-help app is moving from a hand-written loop to the SDK's tool runner, the beta helper that drives the tool-use loop and executes tool functions when Claude requests them. Their old loop had special code for searches that stopped partway, and they want to know whether to carry it over.

Those stops are Claude API responses with `stop_reason: "pause_turn"`, which occur when a server-side tool such as web search brings the server's sampling loop to its iteration limit. The Python tool runner resumes `pause_turn` by itself from `anthropic` 1.1.0, and the TypeScript tool runner does so from `@anthropic-ai/sdk` 0.121.0. On those releases or later, the special code can be dropped.

Each resume counts toward the runner's `max_iterations`. The team should choose that value with resumes in mind as well as ordinary tool turns. On earlier releases, `pause_turn` needs a manual loop.